To check from code that a Claude API request hits the prompt cache, build it once, submit it two times unchanged, show the usage of both responses, and fail if the repeat read zero cached tokens. The Python below assumes a project-supplied `call_claude` that sends the request and returns its usage as a dict.

```python
def probe(request, call_claude):
    runs = [call_claude(request) for _ in range(2)]
    for usage in runs:
        print(usage["input_tokens"],
              usage["cache_creation_input_tokens"],
              usage["cache_read_input_tokens"],
              usage["output_tokens"])
    if runs[1]["cache_read_input_tokens"] == 0:
        raise SystemExit(1)
```

A script of this shape is a cache probe. Its calls are billed, and the project's tools may run during them.